**Conditions that narrow what a hook inherits**

Two conditions reduce the environment that a Claude Code hook process (the process behind a handler for a lifecycle event) inherits from its parent. If the session gets the HIPAA configuration, Anthropic credentials are taken out of the hook's environment. If the environment scrub is on, the variables it covers are withheld from most hooks, though not all of them. You turn the scrub on by giving `CLAUDE_CODE_SUBPROCESS_ENV_SCRUB` the value `1`.

```
CLAUDE_CODE_SUBPROCESS_ENV_SCRUB=1
```